**Seeing a new skill run in VS Code**

To check that a freshly written Agent Skill works, a user sends a request that fits it. With a dice-rolling skill named `roll-dice`, "Roll a d20" is such a request. A permission prompt for a terminal command may appear, and the user allows it so that the command executes. The request is typed in VS Code with GitHub Copilot installed and the project open, in the Copilot Chat panel. Before asking, the user goes to the mode dropdown at the bottom of that panel and picks **Agent** mode.